**Prefix check and condensed older turns**

The prefix check compares every message that came before a returned thinking block, along with `system` and `tools`, on Claude models with preserved thinking. Code that trims, collapses, or summarizes older turns while keeping the latest turns unchanged runs against it, because the kept turns' thinking was about the earlier messages in their original form. Two options exist: let the Claude API write the summary, or remove the thinking from the turns that are kept.